**Where does Claude Code actually run at JPMorganChase, and can agents reach staff logins?**

At JPMorganChase, Claude Code runs in controlled environments on the firm's own infrastructure. One of these is Devspace, the firm's containerized development platform. Anthropic, describing the setup on November 9, 2026, said the intent is to prevent agents from getting direct access to employee credentials or to internal systems. The controlled environments are part of how the firm fits Claude Code into a regulated business.